An administrator who disables web search for an organization causes Claude API requests that use it to fail, whatever the model supports. Tool version matters too, since a model reported as accepting web search is only known to accept at least one version of it. That report is `server_tools.web_search.supported` in the Models API. Its parent flag needs just one of two tools, web search or code execution, to be accepted, and it tells nothing about web fetch or other server tools. That parent flag is `server_tools.supported`.